An operations engineer is preparing Claude Code for her company's accounting team and wants a checklist of what must be in place before they can pull blockchain data into Tres Finance.

The `tres-data-collection-commit` skill in the TRES Finance plugin lists three prerequisites for a commit, Tres Finance's on-chain data collection run. First, the TRES Finance MCP must be connected, with its tools `get_viewer`, `execute`, `build_query` and `introspect` available. Second, the org must be authenticated: `get_viewer` has to succeed and return an `orgName`. Third, at least one wallet must be onboarded.

The third condition exists because a commit on an org with no wallets has nothing to collect. In that case the skill tells Claude to point the user to `tres-wallets-upload` first, the skill that registers wallets in Tres.